# Decision guide: adapting the Claude Code ROI report prompt

The prompt in report-generation-prompt.md (repository anthropics/claude-code-monitoring-guide) has Claude combine Linear sprint data with a JSON block of Claude Code metrics. Unchanged, it requests seven parts: an executive summary with velocity improvements, usage patterns and engagement metrics, Linear issue completion metrics from actual Linear data, a cost analysis with visualizations, actionable insights drawn from tool usage patterns, a before-and-after productivity comparison for Claude Code, and optimization recommendations. It already tells Claude to draw visualizations as Mermaid diagrams and to cite specific Linear ticket IDs where they are relevant, so neither instruction needs adding.

For other needs, the guide suggests these changes:

- **If the JSON still holds the sample numbers,** adjust it to match your actual telemetry data.
- **If the report should reflect your team's situation,** add team-specific context to the prompt.
- **If "the last sprint" is the wrong window,** request a specific time period, for example "for June 1-7, 2025".
- **If a measure is missing,** include additional metrics such as error rates or deployment frequency.
- **If you want to see change over time,** ask for comparisons with previous periods.
- **If you want a report every week,** create a bash script modeled on the template `weekly-report.sh`.

The working lines of that template are:

```bash
METRICS=$(curl -s "http://localhost:9090/api/v1/query?query=..." | jq '...')
claude -p "Using the Linear MCP, analyze our team's velocity... $METRICS ..."
```

The first line pulls metrics from Prometheus and filters them with `jq`. The second hands them to a prompt that uses the Linear MCP, Claude Code's integration with Linear. You supply the Prometheus query and the `jq` filter, since the template leaves both as placeholders.